A ferry operator's timetable assistant has accumulated agent runs, and its developer wants a small command-line helper with four commands: `show`, `ls`, `rm` and `shelve`. She needs to know which SDK call sits behind each one and what argument it expects.

For Managed Agents on Claude Platform, a run is a session, and the TypeScript SDK groups session management under `client.beta.sessions` (beta namespace). Three of the calls, `retrieve`, `delete` and `archive`, take a session ID, which has the `sesn_` prefix. `list()` can be called without arguments.

```typescript
// show
const session = await client.beta.sessions.retrieve("sesn_011CZxAbc123Def456");

// ls
const sessions = await client.beta.sessions.list();

// rm
await client.beta.sessions.delete("sesn_011CZxAbc123Def456");

// shelve
await client.beta.sessions.archive("sesn_011CZxAbc123Def456");
```

Her helper therefore asks for a `sesn_` ID on three commands and for nothing on `ls`. An environment ID, which starts with `env_`, identifies a different object.